**Porting a wait tool declaration to Rust, PHP or C#**

A Claude application with async tools, which answers slow calls at once and delivers their results later, has to list the wait tool among its tools. When you port such an application to Rust, PHP or C#, a typed object expresses that entry, and only the spelling of the 600-second limit differs. Rust chains a method:

```rust
.add_tool(WaitTool20261101::new().max_wait_seconds(600))
```

PHP uses a named argument, with the class `Anthropic\Messages\WaitTool20261101`:

```php
WaitTool20261101::with(maxWaitSeconds: 600)
```

C# sets a property on an element of a `List<ToolUnion>`:

```csharp
new WaitTool20261101 { MaxWaitSeconds = 600 }
```

All three SDKs call the type `WaitTool20261101`.